`v2.5.0(33006)` is the string found in the internal version file of a Zoom Video SDK package for iOS, and the archive that holds it is named `zoom-video-sdk-iOS-2.5.0.zip`. Both identifiers carry the version number 2.5.0, while only the internal one adds 33006 in parentheses. These two values are listed as package evidence in `partner-built/zoom-plugin/skills/video-sdk/ios/references/versioning-and-compatibility.md`, the iOS versioning reference that belongs to the video-sdk skill of the Zoom plugin for Claude in the GitHub repository anthropics/knowledge-work-plugins.